**Q: How do I get just the summary text back from Claude, without anything around it?**

Combine tags with a stop sequence, as the Claude Cookbook guide "Summarization with Claude" (August 7, 2024) does in Python. The prompt asks Claude to wrap the entire summary in `<summary></summary>` tags. A stop sequence on the closing tag trims that tag, and a split drops everything up to and including the opening tag:

```python
response = client.messages.create(
    model="claude-sonnet-5-5",
    max_tokens=max_tokens,
    system="You are a legal expert that summarizes notes on one document.",
    messages=[{"role": "user", "content": final_summary_prompt}],
    stop_sequences=["</summary>"],
)
return get_text(response).split("<summary>", 1)[-1].strip()
```

In this code, `get_text` is the guide's helper for getting the reply text from the response, and `final_summary_prompt` holds the prompt that requests the tags.